**Q: Which settings can Claude for M365 pick up from Entra user attributes with the default sign-in? All of them?**

Only eight. By default, the add-in signs in through Anthropic's Microsoft Entra application, which passes these per-user keys and no others:

| Connection path | Keys |
| - | - |
| LLM gateway | `gateway_url`, `gateway_token` |
| Bedrock direct | `aws_role_arn`, `aws_region` |
| Vertex AI direct | `gcp_project_id`, `gcp_region`, `google_client_id`, `google_client_secret` |

The manifest needs `entra_sso=1` for the add-in to read them. Two of the eight, `gateway_token` and `google_client_secret`, are credentials. Keep them out of extension attributes even though the application can pass them, because attributes are directory data that other tenant members can likely read. Any other key goes through the manifest or a bootstrap endpoint.